**Q: Our Claude Tag channel manager keeps getting an error that the channel's configuration was suspended by an administrator. Nobody remembers suspending anything. What happened?**

That error appears when the channel's own bundle has been detached from the channel. A bundle is the package of credentials, plugins, and other access that Claude uses there. Once it's detached, the channel's managers (the Enterprise plan role for setting up Claude in specific Slack channels) can't save settings for the channel, and they see the message saying the configuration was suspended by an administrator.

Waiting won't help, because the managers don't get a new bundle to replace it. Attach the channel's bundle again to restore their access. An Owner or a Claude Tag admin can attach bundles to a channel.